A vineyard's two-person software team runs everything on AWS and wants an agent that drafts harvest schedules. Two blanks remain in their planning ticket: can they get it where they already work, and must their requests carry anything extra?

Claude Managed Agents is offered on two platforms, the Claude API and Claude Platform on AWS, so the team can pick the second. Its status is beta on both, and the ticket should say so.

The extra item is a beta header. Beta headers give access to experimental features and new model capabilities before those become part of the standard API. Managed Agents requires this one:

```
managed-agents-2026-04-01
```

The value has to be copied exactly, including the date at the end, and it is the required header on either platform.